A graduate student, Oskar, keeps several conda environments for different research projects. He installed the dependencies for Anthropic's Agent SDK workshop (anthropics/agent-sdk-workshop) yesterday, but in a new terminal today the agent fails with "No module named 'claude_agent_sdk'".

That error has two explanations: the workshop's requirements were never installed, or they went into a different Python environment from the one now running. Oskar can tell which by comparing where his interpreter and installer live, then reinstalling:

```bash
# Make sure you're using the same python/pip
which python
which pip

# Reinstall
pip install -r requirements.txt
```

The two paths should belong to the same environment. Anyone using `pyenv`, `conda` or a virtualenv should double-check that the right environment is active, since packages installed in one environment are missing when another one runs the agent.